Tomás is new to a web team and wants a second copy of the project so that Claude can fix a bug while he builds a feature. Before trying it, he asks three things: where the copy will go, what code it starts from, and whether his local files come along.

The Claude Code feature for this is the git worktree, a separate working directory with its own branch that shares the repository's history:

```bash
claude --worktree bugfix-login
```

With default settings, Claude Code creates worktrees under `.claude/worktrees/`, branches them from the repository's default branch, and checks out only tracked files. Tomás's copy therefore lands in `.claude/worktrees/bugfix-login/`, starts from the default branch and not from his feature work, and lacks untracked files such as `.env`.

These defaults suit most sessions and can be changed: `worktree.baseRef` picks the base, `.worktreeinclude` copies gitignored files, and a `WorktreeCreate` hook can change the location.